**Q: How does the Zoom plugin's Windows captions example get wide strings into UTF-8?**

By hand, with a helper named `wstringToUtf8`. This function in the Zoom plugin's Windows Meeting SDK captions example (anthropics/knowledge-work-plugins repository) walks the wide string one `wchar_t` at a time and takes one of three branches. A value below 0x80 becomes a single byte. A value below 0x800 becomes two bytes, a lead byte built on `0xC0` and a continuation byte built on `0x80`. Every other value becomes three bytes: a `0xE0` lead followed by two `0x80` continuation bytes that carry 6 bits each.

```cpp
std::string utf8Str;
for (wchar_t wchar : wstr) {
    if (wchar < 0x80) {
        utf8Str += static_cast<char>(wchar);
    } else if (wchar < 0x800) {
        utf8Str += static_cast<char>(0xC0 | ((wchar >> 6) & 0x1F));
        utf8Str += static_cast<char>(0x80 | (wchar & 0x3F));
    } else {
        utf8Str += static_cast<char>(0xE0 | ((wchar >> 12) & 0x0F));
        utf8Str += static_cast<char>(0x80 | ((wchar >> 6) & 0x3F));
        utf8Str += static_cast<char>(0x80 | (wchar & 0x3F));
    }
}
return utf8Str;
```